The repair function in a home-renovation estimator on Claude Opus 5.6 reads the position from a 400, deletes that one thinking block, and resends. The retry is rejected as well.

This 400 comes from the history-editing check, which binds a thinking block to its conversation and rejects it once the system prompt, tool list or an earlier message has changed. Its `messages.N.content.M` prefix names a single block, but manual removal has to reach further:

- Normally, remove the named block and every thinking block after it.
- If the history contains `role: "system"` messages, or two messages in a row with the same role, remove every thinking block.

The estimator sometimes posts two user messages back to back, such as a room description followed by measurements, so those conversations need the full strip before a single retry. The alternative is `thinking.block_binding.prefix_mismatch_behavior: "drop_block"` under beta `thinking-binding-controls-2026-08-01`. The harness should then stop editing history.